**Q: Most of our credits are gone, but the bar under the balance on the Claude for government Billing page is barely filled. What gives?**

The bar's length reflects only what was used. Credits that expired unspent don't lengthen it. If the "Used and expired" line reads something like "$20,000.00 used (5%) · $280,000.00 expired", the bar represents just the used portion, even though a much larger amount has left the balance through expiry. The bar's color is a separate signal: it follows the spend alerts, which are the warnings raised as the billing account's balance runs low and again when it runs out. To see how much expired since credit was last added, read the figure in the text rather than the bar.